**Our team's Claude Code plugin marketplace is pushed. What do I tell everyone to type so they can get the plugins?**

Have them register the marketplace first, then install plugins from it by name. For a GitHub repository, each teammate runs this in their shell, with your repository's owner and name filled in:

```bash
claude plugin marketplace add <owner>/<repo>
```

The same `claude plugin marketplace add` command also takes the repository URL in place of `<owner>/<repo>`.

Once the marketplace is registered, they install a plugin with `claude plugin install` and its install id, `<entry-name>@<marketplace>`. The entry name is the `name` of the plugin's object in the `plugins` array of `marketplace.json`. They need access to the repository, which can be private.